**Progress updates on async tools are just extra tool results, so they're basically free, right? My build prints a status line every second.**

They aren't free. On the Claude API, a progress update for an async tool call is a `tool_result` block with `"status": "running"`, and every update that you send costs one request plus one response from Claude. A build that prints a line each second would turn into a long series of round trips if you forwarded each line separately.

Buffer the output instead. Collect whatever the build prints between two requests, then send all of it together in one `tool_result` block. Include the job ID, say that the work is still going, and leave out anything that an earlier update already delivered.